**Q: I've built LLM pipelines before, and noisy output is the usual failure. How does Graphite structure its Claude-based review to keep weak comments out?**

As Anthropic's case study describes it, Graphite's code review architecture does two things. It breaks complex code analysis into discrete steps, so that Claude works on one specific task at a time. It then applies multiple validation layers, which include voting, chain of reasoning and self-critique. The purpose of those layers is to ensure that only high-quality comments reach developers. Graphite, a developer platform, reported a 96% positive feedback rate on the AI-generated comments from this reviewer.